**Summing every result's cost gives me a huge number**

*My Claude Agent SDK app runs in streaming input mode. I add up `total_cost_usd` from each turn's result message, since each one is that turn's cost, right? The total looks far too high.*

That assumption is the bug. In streaming input mode, where one `query()` call carries many user turns, `total_cost_usd` and `modelUsage` (`model_usage` in Python) are running totals for the whole call so far. If the call resumed a session, they also include the spend restored from it. Adding them together counts early turns repeatedly. As long as your app never sends `/clear`, `/reset`, or `/new`, take the most recent result as the call total. Those three commands restart the count and need different handling. The cost is a client-side estimate, not billing data.